**Keeping older Zoom Team Chat demo UI working**

Older demo UI may still call `/api/channel/list`, `/api/channel/messages` and `/api/channel/message`; where it does, the backend should keep those paths as compatibility routes. Newly written pages belong at `/team-chat/user-demo` and `/team-chat/bot-demo`. The Zoom plugin's Team Chat troubleshooting guide, in the anthropics/knowledge-work-plugins repository, gives this arrangement as the fix for routes that disagree between the old demo structure and the new one, a mismatch that shows up as a `404` on `/team-chat/api/channel/*`.